**Q: If I hit my plan's limit, does the Home Screen widget Claude made for my iPhone stop, or can it cost me money?**

That depends on usage credits. Custom widgets in Claude for iOS (in beta on the Pro, Max, and Ultra plans) count toward your plan's usage limits. Past the limit, four things use your usage credits if credits are turned on: making a new widget, changing one, the answers a widget gets from Claude, and the safety checks Claude runs on a widget's actions. This can happen even while the Claude app is closed. If you turned on auto-reload, it can buy more credits. Without credits, a widget that asks Claude shows "Usage limit reached."